Hitting 64 working threads slows a Claude Managed Agents (beta) workflow run down, while exceeding its lifetime thread limit ends it. At 64, today's figure and one the API doesn't promise, the run waits for a thread to finish before creating another. The lifetime figure is 1,000 threads, though it shouldn't be treated as a hard ceiling because the count might go past it. Neither limit can be configured; the server sets both. A run that goes over the server's lifetime limit reports `thread_limit_error` in `result.error.type`.